# How to move developers' Claude Code to a new organization

A company that manages Claude Code in the terminal from the Enterprise Admin Console and moves developers to a new organization should plan for a delay. Their computers can go on accepting the earlier organization's commands for up to 30 days. Unless a computer's managed settings name the new organization in `forceLoginOrgUUID`, a user account accepts the new organization's commands only when no other organization's commands ran there in the last 30 days. Setting `allowedAdminConsoleOrgUUIDs` doesn't alter that.

The delay matters most when the new organization's JSON on the **Claude Code** page sets `hooks`. A computer that doesn't accept the organization's commands then skips the organization's connection at the next start, and Claude Code won't start at all unless the developer or the computer sets a provider.

To end the wait early, use one of two methods.

**Method 1: name the organization.** Add the new organization to `forceLoginOrgUUID` in the computer's managed settings. If the computer also runs Claude Desktop on your provider, place this setting next to it:

```json
"parentSettingsBehavior": "merge"
```

**Method 2: remove the lock file.** In the developer's user account on the computer, delete this file:

```
~/.claude/state/hybrid-organization-lock.json
```

Either change takes effect the next time Claude Code starts, so have the developer restart it. Once the computer accepts the new organization, it can apply that organization's `hooks` and `statusLine` (Claude Code 2.1.336 or later) along with the **Helper script**, **AWS profile name**, **AWS config directory**, **GCP credentials file path**, and **OTLP headers helper script** fields.